**Starting a Claude Code self-hosted runner on a Linux VM**

A Claude Code self-hosted runner on a Linux VM is single-use: start it once, on a fresh VM, and replace the VM when the runner exits. This applies to runners behind the self-hosted Agent Proxy (public beta) under the runner egress rule, the network rule that limits what a runner can reach. When a `/healthz` check is what triggers the replacement, it needs two adjustments. Add the check's source to the egress rule's `<monitoring-range>`, and delay the first check until the runner can register.